The largest number of people in a Zoom meeting at once can be derived from join and leave times. Treat every `join_time` as an event with a `delta` of 1 and every `leave_time` as one with a `delta` of -1, order the events chronologically, and walk through them while recording the highest running sum:

```javascript
events.sort((a, b) => a.time - b.time);

let current = 0;
let peak = 0;
events.forEach(e => {
  current += e.delta;
  peak = Math.max(peak, current);
});
```

This is the method of `calculatePeakConcurrent` in the Zoom plugin's "Usage Reporting & Analytics" guide.